**Q: How is accuracy scored in the Claude Cookbook content moderation guide?**

It compares verdicts with labels. In "Content policy enforcement with Claude", every domain ships `samples.jsonl`, which holds submissions (some with creative images) and the expected decision under that domain's policy. With `dom` as the loaded domain and `doc` as its ruleset, the Python loop does this:

```python
for s in samples:
    image = dom["dir"] / s["image"] if s.get("image") else None
    f = extract_fields(
        s["submission"], dom["schema"], doc.get("derived_fields", {}), image_path=image
    )
    v = evaluate(doc["rules"], f, s["context"])
    ok = v.decision == s["expected"]
    fired = ", ".join(r.rule_id for r in v.fired) or "—"
```

A sample counts as correct when the decision matches the label. Each printed row shows the expected decision, the actual decision and the IDs of the rules that fired. The samples are synthetic.